A second redirect URI is part of sign-in setup for the console on a self-hosted Claude Managed Agents server. In the identity provider, open the application registered for the terminal login and add the server's HTTPS address with a trailing slash, for example `https://cma.example.com/`. Then allow the origin, `https://cma.example.com`, for cross-origin (CORS) requests.